A 403 error on a call to Claude Opus 5.6 through Claude Models on Google Cloud (Google managed) can come from the project's data settings. Requests to this model return that status when the project has neither data sharing switched on nor an approval of zero data retention for Claude Opus 5.6. Either one satisfies the requirement.